An automation developer has an agent that operates a desktop and a web browser to fill in supplier forms. She picks apart each action Claude requests by reading raw JSON, and she wants proper C# types in its place. She is also reviewing what else changed for tools since her version, 12.49.0.

Two releases of the Anthropic C# SDK are relevant. Version 12.54.0 (2026-10-07) added typed computer and browser toolset tool calls, which fit her goal of dropping the hand-written parsing. Earlier, version 12.50.0 (2026-09-22) added inline tool definitions and MCP tool-list pinning (beta), where MCP is the Model Context Protocol, the open standard for connecting tools to models. Moving to 12.54.0 takes her past both releases, and the beta label from 12.50.0 is worth noting in her upgrade plan.